A communications officer at a charity has a recorded panel discussion and needs a full version plus a shorter one, with some stretches removed. She also wants a way to see how two versions differ.

The Riverside connector for Claude, which links Claude to the Riverside video and podcast platform, includes tools, named actions Claude can call, for creating and managing edits:

```
editing_create_edit_from_recording
editing_clone_edit
editing_cut_time_ranges
editing_apply_verified_edit_plan
editing_batch
editing_get_revision
editing_compare_revisions
```

Going by the names, `editing_create_edit_from_recording` starts an edit from the panel recording, `editing_clone_edit` copies it for the shorter version, and `editing_cut_time_ranges` removes the unwanted stretches. The pair `editing_get_revision` and `editing_compare_revisions` concern retrieving and comparing revisions, while `editing_apply_verified_edit_plan` and `editing_batch` round out the group. These become available once Riverside is connected through its Claude marketplace listing.